**Ha, the word `ultrathink` went rainbow when I typed it in Claude Code. What triggers that, and can I pick the colors?**

Claude Code draws `ultrathink` in the prompt input with a seven-color rainbow gradient when the word can raise the effort for that turn. A custom theme can change the gradient. The tokens follow two patterns, `rainbow_<color>` and `rainbow_<color>_shimmer`, and `<color>` is one of `red`, `orange`, `yellow`, `green`, `blue`, `indigo` or `violet`. To adjust the last color, for instance, put this in a theme file in `~/.claude/themes/`:

```json
{
  "base": "dark",
  "overrides": {
    "rainbow_violet": "#8b5cf6",
    "rainbow_violet_shimmer": "#c4b5fd"
  }
}
```

The colors you don't override keep the base preset's values.